Every afternoon, a senior reviewer at a scheduling-software firm faces a queue of pull requests written by agents. Reading each diff tells her what changed, but not whether the feature works when someone uses it, and she hesitates before pressing merge.

Niteshift, a cloud agent platform powered by Claude, addresses this worry. The company claims that every change made on its platform is grounded in a fully verifiable system so that teams can merge with confidence. In Niteshift's description, a verified change arrives with three things: a live preview, a video walkthrough, and passing CI checks, where CI (continuous integration) checks are the automated checks run against a change. The reviewer can look at the live preview, watch the walkthrough, and see that the checks passed. Niteshift presents these as the reason a team can trust changes that its agents make.